An engineering manager at an e-commerce company notices a Claude Code configuration that she does not recognize. She asks Wei, a developer on her team, to find out who made it and to pull its original contents from the activity log.

Wei can deliver only the first half from that log. The Claude Compliance API records the creation of a Claude Code managed-settings profile as `org_claude_code_managed_settings_profile_created`:

```http
GET /v1/compliance/activities?activity_types[]=org_claude_code_managed_settings_profile_created
```

The record has an `actor`, a `profile_id` (the new profile's tagged ID, `cmsp_...`), a `current_version` (the profile's initial version number) and an optional `attestations` array. It refers to the profile's contents only by identifier and version. The settings document itself is not part of the activity record, so Wei can report who created which profile at which version, but not what the settings were.